**Q: For a device protocol, I'd guess the clinical trial protocol skill cites the predicate's 510(k). Correct?**

That's correct. When the intervention is a device, Step 4 of the clinical trial protocol skill in Anthropic's life-sciences GitHub repository asks for 5-10 device-specific references, and the predicate device's FDA 510(k) Summary, cited by its K number, is the first type shown.

Three more types are listed. One is the FDA De Novo Classification Order for the device, identified by its DEN number. Another is the FDA device classification, cited with its product code. The last is FDA's Class II Special Controls Guidance for the device type. This whole category applies only to device trials.